A freelance web developer who uses Claude Code with an API key steps away for ten minutes between prompts, and he wants to understand why the first turn after a pause costs more.

The prompt cache, the saved state that spares the server from reprocessing the unchanged start of a request, expires. According to Lydia Hallie's article "Maximizing the value of your Claude Code sessions", it lasts an hour on a subscription and five minutes on an API key, and every turn resets the clock. Returning later than that means the next turn prefills, or reprocesses, the whole conversation.

On an API key, this setting extends the lifetime to an hour:

```
ENABLE_PROMPT_CACHING_1H=1
```

Resuming an old session almost always triggers a full prefill as well: the cache is usually gone by then, and the system prompt gets rebuilt at launch anyway.